**Q: If untrusted file text is only allowed in a tool result, must I wait for Claude to request it, or can my code supply it?**

Both routes work with the Claude API, whenever you first load the file or it changes. This applies to a file your user wouldn't expect Claude to trust, such as an `AGENTS.md` that other people can edit.

One option is to tell Claude to read the file with a tool, leaving the file's text out of your message.

The other is to write the tool call yourself. Once the next user message is in place, append two messages: first an `assistant` message containing a `tool_use` block, then a `user` message with a `tool_result` block that holds the file's text.